**Auto mode denial messages**

Auto mode denials in Claude Code, where a rule blocks an action that Claude attempted, were improved in version 2.1.268 (September 10, 2026). The message that Claude received began naming the rule that blocked the action. It also asked Claude to try a safer method and to finish unrelated work before stopping to ask the user.